Zero data retention (ZDR), customer-managed encryption keys (CMEK) and HIPAA readiness are examples of data handling configurations that put an organization outside automated Skill checks. Timing creates another gap: Skills present before the feature was switched on are left out too. Both limits belong to Skill content scanning, which Claude Enterprise organizations enable for custom Skills in claude.ai and Claude Cowork.